**Q: My Claude agent's tool results are small, yet input tokens climb on every turn. Shouldn't each request only carry the newest result?**

No, each request carries the whole conversation. With every tool use, the entire history, including all previous tool results, is sent to Claude again. Without context compaction (replacing the history with a summary), input therefore grows linearly as turns accumulate.

The Claude Cookbook tutorial "Automatic context compaction" (November 24, 2025) measured this with a support-ticket agent on the Anthropic Python SDK tool runner, `client.beta.messages.tool_runner`. Turn 1 sent 1,537 input tokens and turn 37 sent 9,475. Processing just five tickets consumed 204,416 input tokens in total, because each turn resent everything before it.